Does the tracing setting belong to a whole client, or to a single Claude API request? In the Anthropic PHP SDK, the answer decides where the OpenTelemetry setting is written. Choices about the client, such as a specific tracer provider, content recording or turning spans off, go to the constructor of `Anthropic\Client`. A choice about one request, such as its conversation ID, travels with that call in `requestOptions`. Both levels use the same name, `openTelemetry`: a named argument in the first case, an array key in the second.

```php
$quietClient = new Client(openTelemetry: false); // client level

// call level, as an argument of a method such as messages->create():
// requestOptions: ['openTelemetry' => ['conversationId' => 'conv_42']]
```